**Q: Non-serious adverse events: is it right that the protocol itself sets when the investigator reports them to the sponsor?**

Yes. Section 8.3.5 of the FDA clinical protocol template in Anthropic's clinical-trial-protocol skill quotes 21 CFR 312.64(b) on this point: "...The investigator must record nonserious adverse events and report them to the sponsor according to the timetable for reporting specified in the protocol". The investigator therefore has two duties for these events, recording them and reporting them to the sponsor, and the schedule comes from the protocol. The template accordingly asks protocol writers to describe the adverse event reporting procedures, including timeframes.